**Where Claude finds brand files and saves the skill definition**

To build a brand skill in Claude Cowork, Claude needs a place to read brand material from and a place to save the skill definition it writes. One local folder serves both purposes. A folder named Brand / System-Source, for example, might contain brand-guidelines-2026.pdf, voice-and-tone.docx and tokens.json. After gathering files like these on your machine, you grant Claude access through the Claude desktop app, and that folder becomes the working folder.